**Usage-based Claude Enterprise plan. Which seats get Claude Code?**

Two of the three seat types on usage-based Claude Enterprise plans include it:

| Seat type | Claude Code access |
|---|---|
| Chat | No |
| Chat + Code | Yes |
| Claude Enterprise | Yes |

Someone on a Chat seat has no Claude Code access. As the administrator, check that every user who needs Claude Code holds a seat type that includes it, meaning Chat + Code or Claude Enterprise. The Standard and Premium seat names belong to legacy seat-based plans, not to the usage-based pricing model.